A manufacturing systems analyst suggests a time-saver: have Claude strip the sensitive lines from each defect report automatically and hand back only the clean copy.

The root-cause-capa skill in Anthropic's Claude for Manufacturing plugin rules that out: "Never a silent filter." A redaction that happens invisibly is one nobody has checked, and the document is going to a customer under a contractual format. The skill tells Claude to produce the redaction of an 8D problem-solving report as a reviewable diff, not a filtered output, with every change shown side by side with its reason. The table has four columns, as in these example rows:

| Location | Internal | Customer version | Why |
|---|---|---|---|
| D2 | "480 parts, $18,400 at standard cost" | "480 parts" | Cost |
| D5 | unchanged | unchanged | — |

The quality owner reviews and approves that diff.